On Microsoft Foundry, every Claude model has multilingual support through the Messages API, with the status Available. Multilingual support refers to Claude reading and writing most world languages that use standard Unicode characters, and in the Messages API it is always on. The Messages API is the only API listed for this capability on Microsoft Foundry. Managed Agents, which is listed for multilingual support on the Claude API, Claude Platform on AWS, and Claude Models on Google Cloud (Anthropic managed), has no such entry for Foundry.